A developer inheriting a prompt-approval service at a stationery manufacturer finds a flag that lets calls through when they carry no signature. Nobody remembers why it exists, and he wants to know whether it is safe to delete.

It depends on the organization's history with Inference hooks, the Claude Enterprise-only feature that calls this service. Once an organization has a signing secret, Anthropic signs every request, including the connection test, and enabling the feature requires a secret. Unsigned requests should therefore be rejected.

There is one exception. An organization that enabled Inference hooks before the secret was required keeps sending unsigned requests until its administrator generates one. The developer should ask the administrator whether the secret exists. If it doesn't, the flag stays only until the administrator confirms that it does; after that confirmation, the server rejects anything unsigned.